The last person Devon brought onto his community theater's staff spent her first morning without a desk or signed forms. Nobody had thought past the offer letter. A new box office coordinator accepted yesterday, and Devon wants a schedule for the early months and a list of what must happen before she walks in.

Claude Cowork fits here. Once a hire is made, Claude can plan the new team member's first 90 days, and the plan starts with the paperwork and setup needed before day one. The Claude Academy tutorial "Hire and onboard a new team member with Claude" demonstrates this step: after an operations manager hires a development associate, Claude lays out that associate's first 90 days. Devon can ask Claude in Claude Cowork to plan the coordinator's first 90 days the same way, beginning before her start date.